# Troubleshooting: did my Claude Desktop SSH settings take effect?

**Situation.** You deployed `sshConfigs` (saved SSH connections), `sshHostAllowlist` (approved SSH hosts), or `disableDesktopLocalSessions` (turns off sessions on the user's own computer) through Claude Code's managed settings. Your users sign in to Claude Desktop with a Claude account, and you can't tell whether the keys applied.

**Where to look.** Each key leaves a visible effect in Desktop's environment selector. Restart Desktop on a computer that received the keys, then open the selector in the **Code** tab.

| What you deployed | What you see if it applied |
| - | - |
| An SSH connection | Its name under **SSH** or **Other machines** |
| `disableDesktopLocalSessions` set to `true` | The computer under test is grayed out or missing from the list |
| `sshHostAllowlist` set to `[]` | No saved connections, and no **Add SSH connection** |

**The connection's name isn't visible.** Open the **SSH**, **More**, or `Show <count> more` row before you conclude that the key failed.

**The allowlist has entries.** Test it directly. Add an SSH connection to a hostname outside the list, for example `other.example.com`, and select **Test connection**. An applied allowlist produces `Connection failed: Blocked by policy`.

**The key didn't apply.** Start with where you put it. If any policy key is set in Claude Code's mobile device management (MDM) policy on that computer, Desktop by default ignores the SSH keys in the managed settings file, so they belong in the policy. Desktop also ignores them in its own device management policy when users have a Claude account. When the keys are in a managed settings file, confirm that the file is valid JSON and that every user's account can read it.